While scripting captions for a museum's photo archive, Ingrid searches Anthropic's Python SDK for the call that sends a picture along with a question. The one to use is `client.messages.create`, the Messages API call. The Claude Cookbook notebook on vision best practices (May 8, 2024) sends each of its image prompts as `client.messages.create(model=MODEL_NAME, max_tokens=2048, messages=message_list)`, with `MODEL_NAME` set to `claude-opus-5-5`. The picture and the question both live inside `message_list`, as `image` and `text` content blocks of a `user` message. When reading the reply, Ingrid selects text blocks by type and not by position, because the response may lead with a thinking block.

```python
import base64
from anthropic import Anthropic

client = Anthropic()
MODEL_NAME = "claude-opus-5-5"

with open("harbor.jpg", "rb") as image_file:
    data = base64.b64encode(image_file.read()).decode("utf-8")

message_list = [
    {
        "role": "user",
        "content": [
            {"type": "image", "source": {"type": "base64", "media_type": "image/jpeg", "data": data}},
            {"type": "text", "text": "Write a one-sentence caption for this photo."},
        ],
    }
]
response = client.messages.create(model=MODEL_NAME, max_tokens=2048, messages=message_list)
print("".join(block.text for block in response.content if block.type == "text"))
```